**Identifying the customer who pays**

How does the Claude API know which linked customer to charge? In the linked billing beta, it depends on the credential. When the request authenticates with the customer's access token, no profile header is necessary. Otherwise, a request whose `billing_policy` sets `bill_to: "user_profile"` has to name the customer by sending their user profile ID in `anthropic-user-profile-id`. A user profile is your record that the customer's Claude organization is linked to. Forgetting to send its ID produces HTTP 400 with the code `user_profile_required`.